**Q: We already parse responses from Claude's server-side fallback. Will responses from the SDK middleware version look familiar, or does it hide the switch?**

The switch is visible, and the response will look familiar. Client-side fallback, the beta SDK middleware that resends a refused Messages request to the next model you list, reports its result the way server-side fallback does in two respects. The response names the model that actually answered, which in Python you read from `response.model`. It also contains `fallback` blocks, which mark each handover from one model to another. The two aren't identical, however. Some details differ, and the Non-streaming part of the client-side fallback reference documentation lists them, so compare that list with your parser before reusing it unchanged.